**Q: What is `clear_at_least` good for in an agent that mixes async and ordinary tools?**

It reduces repeated prompt cache invalidation. On the Claude Messages API, the context editing strategy `clear_tool_uses_20250919` leaves every async tool call and all of its results in place, even once the call has ended. Async tools are those whose calls can return results later in the conversation.

Because those results stay, they can hold the prompt above an `input_tokens` trigger, which is the default trigger type. From then on, each new ordinary tool result can cause an older one to be cleared, and every such clearing invalidates the prompt cache. Setting `clear_at_least` makes the clearing happen in larger batches. It doesn't change how async calls are treated, and they remain in the prompt.